**Reading Claude Code session JSON in JavaScript to show cost**

Node.js reads stdin asynchronously through events, so a JavaScript script for the Claude Code status line (the bottom bar that shows a script's output) appends each chunk to a string and parses the JSON once the stream ends. From the parsed object it takes the estimated dollar cost and the elapsed milliseconds, defaulting each to 0, and renders the cost with two decimals through `cost.toFixed(2)`. That is the structure of the Node.js cost-tracking example, shortened here:

```javascript
let input = '';
process.stdin.on('data', chunk => input += chunk);
process.stdin.on('end', () => {
    const data = JSON.parse(input);
    const cost = data.cost?.total_cost_usd || 0;
    const durationMs = data.cost?.total_duration_ms || 0;
    console.log(`$${cost.toFixed(2)}`);
});
```